A coworking-space booking product uses a hosted login service, and its OAuth flow for Claude has always jumped from the password form straight back to Claude without asking the member anything. The developer wants new members to register as they add the connector.

Two prerequisites of sign-up from a connector (signing in with Claude, in beta) need checking. First, the developer must control both the authorization endpoint and the login page. Having a vendor host them is acceptable as long as that control exists. Second, the product needs a permission screen: the page where a person allows an OAuth client, such as Claude, to access their account with the booking product. The current flow has no such page, so one has to be added. It is separate from Claude's approval page, where the person approves the product's sign-in request to `auth.claude.com`.